To get a digest that covers the right dates, draws on the right conversations and shows trends visually, a person spells out each of these when prompting Claude. The dates come from stating which week to summarize. The focus comes from listing the most important channels or topics. The charts come from requesting an interactive publication with data visualizations. Together these instructions form the task description for a company newsletter, which Claude builds from the workspaces it has been connected to.